**Follow-up instructions for a Managed Agents session: new session every time?**

*My agent finished reviewing one file, and I want it to look at another. I assumed each instruction needs a fresh session.*

You can keep the session you have. Claude Managed Agents (in beta, under the `managed-agents-2026-04-01` header) is driven by events, and one event type, `user.message`, both starts the agent's work and continues it. With the Python SDK, pass the session's ID and a list of events:

```python
client.beta.sessions.events.send(
    session.id,
    events=[
        {
            "type": "user.message",
            "content": [
                {
                    "type": "text",
                    "text": "Analyze the performance of the sort function in utils.py",
                },
            ],
        },
    ],
)
```

The instruction goes in `content` as a text block. If you want to watch the response live, open the session's event stream before sending, because a stream delivers only the events emitted after it opens.